Shell commands that escape the limits of `coworkEgressAllowedHosts` and `allowedWorkspaceFolders` are possible in Claude Desktop Code sessions on some Linux hosts, such as Ubuntu 24.04 over SSH. In third-party (3P) deployments, v4.16336.0 of 2026-11-03 made commands run outside the sandbox where they had earlier failed because AppArmor stopped it. To bring sandboxing back on such a host, install there an AppArmor profile for bubblewrap.